**Q: I thought a Cowork plugin only made sense for a step-by-step workflow. Our finance skills have nothing to do with each other. Any point bundling them?**

There is. A sequential process is only one of two shapes a Claude Cowork plugin can take. The other gathers the skills a team uses most for its recurring jobs, and those skills don't have to depend on one another. A finance plugin, for instance, could hold separate skills for variance analysis, financial modeling, investment-memo drafting and quarterly reports. The payoff shows up with new teammates, who install a single plugin and have the team's whole toolkit. Both shapes are useful and both are common.